**Omitting the `Claude-Session` trailer and session URL in Claude Code**

A `Claude-Session` trailer on a commit, or a claude.ai session URL in a pull request description, comes from a Claude Code cloud or Remote Control session. By default Claude Code instructs Claude to add that link. To leave it out, put the following in a user, project, local, or managed settings file:

```json
{ "attribution": { "sessionUrl": false } }
```

The key is `attribution.sessionUrl`, and one value governs both the commit trailer and the pull request URL.